Camille registered her lab's collector under a proper hostname, but that name points to a machine on the office's private network. No Claude spans have arrived, although her laptop reaches the collector without trouble.

For a telemetry destination in the Claude API (beta organization endpoints), this is an invalid address. The term covers a DNS answer saying that the hostname doesn't exist or has no address. It also covers an address that isn't publicly routable or is reserved, for example loopback, link-local, private-network or cloud-metadata addresses. The API doesn't connect to such an address and retries the delivery a bounded number of times. If failures last past Anthropic's threshold and the latest one was of this kind, the destination is disabled with reason `invalid_address`.

A DNS lookup timeout or server failure counts as a temporary DNS failure instead. Camille's hostname needs to resolve to a publicly routable address.